PR Steward, the Claude Ship agent that works on failing checks, merge conflicts and review feedback on GitHub pull requests, has no spend limit of its own until the organization sets one. It is billed on tokens through usage credits, separately from the plan's included usage. Anthropic noted this when it released PR Steward in public beta on November 23, 2026.